**Decision guide: choosing a skill in X Ads - Automations.app**

The X Ads - Automations.app plugin on the Claude marketplace includes the skills x-ads-attribution, x-ads-audience-review, x-ads-budget-pacing, x-ads-campaign-plan, x-ads-conversion-qa and x-ads-creative-brief. Four of them match common questions about X Ads (Twitter Ads) campaigns.

**Where will spend end up?** Choose x-ads-budget-pacing. Working from actual spend and elapsed eligible days, it projects base-case end spend by multiplying average daily spend by remaining eligible days and adding to-date spend. It also weighs required daily spend against recent delivery.

**Is the conversion event recorded as intended?** Choose x-ads-conversion-qa. Claude is instructed to use sanitized summaries to confirm the event name, account, intended trigger and first/last observed occurrence. It is also told to compare confirmed business events with platform events over matched dates.

**How do X's conversions line up with the business's own results?** Choose x-ads-attribution. It calls for a side-by-side ledger of dates, currency, event, date basis, click/view windows, models, coverage, deduplication, revenue and maturity. Both X attributed conversions and observed site/CRM (customer relationship management) results are to be shown.

**How should targeting be tested?** Choose x-ads-audience-review. It tells Claude to set a baseline and to test targeting levers one at a time. The skill adds two cautions: X keywords serve as signals rather than Google Search query match types, and follower look-alikes are similar audiences, not guaranteed followers.